Restrictions on Covered Models are the caveat to remember when asking whether Claude's thinking after a tool result qualifies for zero data retention, usually shortened to ZDR. It does qualify, but the eligibility is not unconditional for models in that category. The Claude Platform feature that holds this eligible status is interleaved thinking, the thinking that takes place between tool calls.